After reloading VS Code, a technical writer sees her long conversation with Claude come back as an empty space. For a moment she fears the whole exchange about her style guide is gone and reaches to reload again.

No action is needed. In the Claude Code VS Code extension, a conversation that you resume, or one that comes back after a reload, can stay blank while its Claude Code process starts. After about a second, one of two status lines appears in the empty space: `Waiting for your plugins…` or `Starting Claude Code…`.

She should simply wait. The messages appear as soon as the process is ready. If starting takes longer, they appear after 20 seconds.